In Claude Code's fullscreen rendering, the conversation behind command dialogs like `/model` can be shown either dimmed or at full brightness. Starting with v2.1.346, the environment variable `CLAUDE_CODE_DIM_BEHIND_DIALOGS` makes the choice: `1` dims and `0` keeps full brightness. Dimming has one exception, as a value of `1` does not dim the conversation if `CLAUDE_CODE_ACCESSIBILITY` is also set to `1`.

```json
{
  "env": {
    "CLAUDE_CODE_DIM_BEHIND_DIALOGS": "1"
  }
}
```